Case rounds, one-on-ones and watching students in action remain part of a law school clinic's supervision even after the clinic adopts a formal review queue. The queue only gates work product, and no item in it is approved automatically, since that decision rests with the professor. Anthropic's Claude for Law School Clinics plugin sets out these boundaries in its `supervisor-review-queue` skill, which lists auto-approving and replacing the clinic's existing supervision structure among the things it does not do.